**Quick check: `demand-received` stops at triage and never sends a reply, correct?**

Correct. In the litigation-legal plugin of Anthropic's claude-for-legal repository, the `demand-received` skill does not send a response to an inbound demand letter. Its work ends at the triage decision, meaning the choice of how to handle the demand after the skill has extracted the fields, cross-checked the matter portfolio, assessed merit and presented response options with a recommendation.

Drafting belongs to a separate skill. Response drafts are written in `demand-draft`, so that is the skill to look to when a reply to the demand needs to be put on paper.